# Troubleshooting: Claude API telemetry destination updates that don't go through

These entries cover `POST /v1/organizations/telemetry_destinations/{destination_id}`, which edits a telemetry destination, an OTLP/HTTP endpoint that receives OpenTelemetry spans from an organization's workspaces.

**The response is a 409 `conflict_error`.** A different request modified the destination while your update was running. Fetch the destination again, then retry the update.

**The body sends `null` where it isn't allowed.** The values that accept `null` are `display_name`, `traces`, `traces.endpoint_url`, `traces.content_mode`, `traces.max_content_bytes` and individual entries inside `headers`. The `headers`, `state` and `workspaces` fields can't be `null` themselves.

**The host changed, but the traces URL wasn't addressed.** If the destination has a `traces.endpoint_url`, an update that gives `endpoint_url` a new hostname or port has to set `traces.endpoint_url` too. Give it a URL with the new hostname and port, or send `null`.

**One short header value seems to break the size limit.** The resulting header set must stay within the limits that apply on create, including 16,384 bytes. When a request sets a value, every stored value that it doesn't set is counted as 4,096 bytes, because you can't read its real length. On a destination with four or more other headers, changing one header therefore means resending the values of the others in that request.

**A workspace scope change is refused.** The `workspaces` field takes the new scope in the same form as on create. While the destination's list holds more than 750 workspaces, the API refuses any update that changes the scope's type or sends `workspace_ids`.